**Comparing the Two Components of Explain by Scrimba**

The Explain by Scrimba plugin for Claude ships with two parts whose names are easy to confuse. One is called Scrimba Explain and the other is called explain, and they do different jobs.

Scrimba Explain is the connecting piece. Its stated function is to connect to scrimba.com, the site where the plugin's output lives.

The explain component is the producing piece. It creates a Scrimba video explainer, which Scrimba defines as an instantly generated video rendered live on scrimba.com. Such a video carries narration and animations, and it can also include mermaid diagrams (diagrams defined in text), LaTeX maths (formulas written in LaTeX notation) and precisely composed code walkthroughs.

Both components point to the same destination. Scrimba Explain connects to scrimba.com, and explain renders its videos there. This matches how Scrimba describes the plugin as a whole: the narrated slideshows are built live with animations, diagrams, maths and code, and they are made available at a scrimba.com link that the user can share.

A simple way to keep the names apart is by their verbs. Scrimba Explain connects, and explain creates.